The get-started skill in the AI Lawyer plugin for Claude helps a user set up and try AI Lawyer after connecting it. Four situations call for it: the user has just connected AI Lawyer, the user asks what it can do, the user asks how to start, or a tool answers that the account has no active plan.